**Our product team wants a step-by-step tracker ("Read the contracts", then "Reconcile the findings") for workflows in Claude Managed Agents. Where does that data come from?**

Those steps are the run's phases, and two session events track them: `workflow_run.phase_started` and `workflow_run.phase_ended`. A workflow run is one execution of the multi-agent program that the agent writes, and Claude Managed Agents is in beta. Live, you read these events from the stream. After a reconnect, list the session's past events, because the stream doesn't replay them.

Phase names come from `workflow_run.created`. In Python, inside your event loop:

```python
match event.type:
    case "workflow_run.created":
        for phase in event.phases:
            phase_names[event.workflow_run_id, phase.id] = phase.name
    case "workflow_run.phase_started":
        key = (event.workflow_run_id, event.workflow_run_phase_id)
        print(phase_names.get(key, event.workflow_run_phase_id))
```

Here `phase_names` is a dictionary of your own.